Restoring a backup of self-hosted Claude Managed Agents can undo changes made after that backup was taken. On a release with workload authorization grants (beta), two repairs follow. Each deletion made since the backup is repeated. Any agent whose access you had stopped gets its access stopped once more. Both come before the removed `wag` credential and authorization server hosts are listed again.